**A step between `high` and `max` for Opus 4.7**

Claude Code users on Claude Opus 4.7 who wanted more effort than `high` without going all the way to `max` got an intermediate setting in version 2.1.111 (April 16, 2026). That setting is named `xhigh`. Users could pick it from the model picker, set it with the `/effort` slash command, or pass it through the `--effort` flag. As of that release, a model other than Opus 4.7 did not run at `xhigh` and dropped back to the `high` level.